Real estate broker Callum wants his client software to generate a one-time booking link for each buyer. His developer also plans to call Zoom's endpoint for creating shares and asks whether one permission handles both jobs.

Two separate scopes are listed. Zoom Scheduler's granular OAuth scopes, the permission strings assigned to API endpoints, appear in the Zoom plugin's reference in Anthropic's `knowledge-work-plugins` repository, where these endpoints fall under "scheduling links" and "shares":

| Endpoint | Scopes |
|---|---|
| Single use link | `scheduler:write:single_use_link` or `scheduler:write:single_use_link:admin` |
| Create shares | `scheduler:write:share` or `scheduler:write:share:admin` |

Both use the `write` verb, and both come in an unsuffixed form and an `:admin` form. The resource names differ: `single_use_link` for the link and the singular `share` for "Create shares". Callum's developer should request one scope from each row to call both endpoints.